The **Test users** list controls who can link a Linked billing OAuth app before it goes live. Linked billing is the beta Claude Platform feature that lets customers pay for a product's Claude usage through their own Claude organization. Every newly created app begins in testing, and for as long as it isn't live, only the people on that list are able to link it.